**`tools.N.custom.name: String should have at most 128 characters`**

```text
API Error: 400 ... tools.N.custom.name: String should have at most 128 characters
```

Claude Code versions before v2.1.292 produced this error when an MCP server listed a tool whose full name was longer than 128 characters. Those versions sent the tool regardless of its length, and the Claude API rejected every request that included it. From v2.1.292, Claude Code leaves such a tool out of the tools it sends.